An IT administrator is writing an internal guide to an add-on her colleagues use with Claude, and she wants the exact name of everything it exposes.

The Claude marketplace listing for the Parallel Search plugin, which offers web search, web research and web scraping for public pages, names 12 tools:

```
web_search
web_fetch
web_research
web_decisions
find_verticals
search_vertical
image_search
send_feedback
web_monitor_create
web_monitor_list
web_monitor_events
web_monitor_cancel
```

Four of the names begin with `web_monitor_`, and two, `find_verticals` and `search_vertical`, refer to verticals. Her guide should not promise that every colleague will see all 12, because the listing states that "Tool availability varies by account and client." Research, advanced image search and monitoring also require sign-in.